**Q: I've got effort configured in several places for Claude Code, and I've lost track. Which one wins?**

Claude Code works down this list and uses the first item that applies as the session's effort level, the control for how much Claude reasons:

1. The `CLAUDE_CODE_EFFORT_LEVEL` environment variable
2. A level picked in the session, such as with `/effort`, the `/model` picker or the Agent SDK's `applyFlagSettings()`
3. The `--effort` flag at launch
4. Your settings, meaning the level saved for the model or an `effortLevel` key
5. The model's default effort

So a level chosen with `/effort` outranks the `--effort` flag you launched with, and the environment variable outranks both. If your picks in the session seem to change nothing, check whether `CLAUDE_CODE_EFFORT_LEVEL` is set.